**Q: First commands for the openshell-policy demo? I don't have API access set up yet.**

Installing and testing the `agentpolicy` tool in the `openshell-policy` quickstart (anthropics/claude-quickstarts) needs neither API access nor OpenShell:

```sh
cd managed-agents/self-hosted-sandboxes/openshell-policy
make dev
make test
source .venv/bin/activate
```

`make dev` creates a `.venv` with `agentpolicy` and generates the OpenShell gRPC client. Next come the signatures:

```sh
make keys
make check
```

`make keys` makes a demo copy of `policy/` in `state/demo`, trusts a local key there, and signs every ceiling (the file capping an agent kind's network access). `make check` verifies each signature and proves each profile's grants inside its ceiling. The demo `hello` profile's ceiling lets curl read `example.com` and nothing else.